Transcripts are the files that let reviewers in Enterprise Frontier Safeguards (beta) read the messages in a Safety Case, Anthropic's request that your team investigate a set of messages. Each one is a JSON object covering a single message: the prompt you sent and Claude's response. The Safety Case file points to it through `object_key`. Expect differences from the original traffic. Anthropic redacts MCP server tokens and removes thinking blocks, and an image or a document can appear only as a placeholder.